`read:compliance_org_data` reads Security posture through the Compliance API, yet by itself it doesn't show who made an attestation. For that detail, an Enterprise Admin API key that lacks `read:org_audit` must also hold `read:compliance_user_data`. With both scopes selected, the key reads the attestation's maker where the endpoint returns it for the Claude Enterprise organization. Like all Compliance API scopes, these two work only while the Compliance API is on.